Buyers who read a good sell-side teaser should come away wanting to sign the non-disclosure agreement (NDA) so they can find out more. Closing the deal is not the document's role; generating interest is, which is why it should stay tight and compelling under the rule "Less is more". This guidance comes from the Important Notes of the teaser skill in the Investment Banking plugin, in Anthropic's GitHub repository anthropics/financial-services.